A rigorous process running from buyer sourcing to deal execution was once reserved for much larger transactions, and some businesses historically couldn't attract investment banking coverage at all. Anthropic's customer case study says that, a year in, such businesses were receiving that same rigor of process from OffDeal, an AI-native investment bank whose agent, Archie, is built on the Claude Agent SDK.